To quote a house move, a removals company's agent on Claude Haiku 5.5 calls a distance tool, a van-availability tool and a pricing tool in sequence. A developer noticed that the last steps are routine and added logic that shuts off reasoning after the second tool result, while the quote is still being assembled.

That is the wrong moment. On the Messages API, `thinking.type` should change between turns, never during a tool loop, the run of tool calls and results that leads up to an answer. The developer should let the quote finish and send `thinking={"type": "disabled"}` starting with the customer's next message. Claude Haiku 5.5 accepts that value at `high` effort or lower.

Even a well-timed switch has a cost: changing `thinking.type` makes cached messages miss the cache. Thinking blocks kept from earlier turns also continue to be billed as input.